**OTLP endpoints set by the desktop app or a self-hosted runner**

The Claude desktop app, or a self-hosted environment runner, can set an OTLP endpoint (the address of an OpenTelemetry collector) in the environment in which it starts Claude Code. Claude Code then treats developer-set variables as it does when an administrator's managed settings define the destination, and removes them in the same way. Variables that the app or runner set are kept. This behavior requires Claude Code v2.1.251 or later.